Where can an agent have remote Model Context Protocol (MCP) servers declared on it, rather than passed in each request? Three platforms list that option, in beta and with all models: Claude Platform on AWS, Claude Models on Google Cloud (Anthropic managed), and the Claude API. A Microsoft Foundry deployment has the Messages API as its only listed route to the MCP connector. The product that offers the agent-level option on the other three platforms is Claude Managed Agents.